A call center trainer is writing a script for new hires. When a caller starts a shared browsing session on the company's website, she needs to explain what connects the representative to that particular caller.

In the Zoom plugin's example for the Zoom Cobrowse SDK, in Anthropic's knowledge-work-plugins repository, the link is a PIN. On the customer's page, where `cobrowse` is the `ZoomCobrowse` object, `startSession()` returns a session object, and its `session.pin` value is displayed to the customer:

```javascript
const session = await cobrowse.startSession();

// Display PIN to customer
alert(`Your session PIN: ${session.pin}`);
```

That PIN goes into the URL the agent uses to join, `https://cobrowse.zoom.us/agent?pin={PIN}`, in place of `{PIN}`. Because the example shows the PIN to the customer, the trainer's script can have the representative ask the caller for the PIN on screen.